One agent equipped with skills, interface components exposed as tools, and safety rules that the harness enforces form part of a design for commerce agents on Claude. Prompt caching, memory, and evals complete the list. These six ideas underlie the customer-facing shopping agent and the store-side merchant agent in the open-source blueprint named Claude for commerce.